New Relic, a plugin for Claude Code, covers five tasks according to its listing in the Claude plugin marketplace. Users can investigate APM performance, analyze cloud costs, debug Kubernetes, write NRQL queries and respond to alerts. The listing says that all five are done from the terminal and draw on New Relic telemetry data.